`agent.message` is the Claude Managed Agents (beta) event that holds the content blocks of the agent's response. `agent.thinking` differs: it signals forward progress through extended thinking and nothing more, so the thinking content is not in it. A third agent event, `agent.thread_context_compacted`, reports that the conversation history was compacted to fit the context window.